**Extended output: the nine models that reach 300K**

Extended output is a batches beta in the Claude API that lifts the output ceiling to 300K tokens. It covers nine models: Claude Opus 5.5, Opus 5, Opus 4.8, Opus 4.7, Opus 4.6, Sonnet 5.5, Sonnet 5, Sonnet 4.6 and Haiku 5.5. The higher figure needs both a batch and the beta. In any other request, each of these models has a maximum of 128K output tokens.